A saved login in Claude (beta, rolling out gradually on Pro, Max, and Ultra plans in the US) is created during a task. Ask Claude to do something that needs a sign-in. When the sign-in card appears, open the form and type your details. Check "Save for next time" and select "Continue." Choose a permission mode, "Ask every time" or "Always allow," then select "Save and sign in" or "Always allow and sign in." If you don't want to save, leave the box unchecked or select "Sign in without saving."